Evidence that a corrective action worked, and a human signature closing the case, do not exist at the time an 8D is first drafted. Convincing filler in those places could slip by a reviewer and be accepted. So the disciplines that need them, D6 Implement and verify and D8 Close and recognize, stay as placeholders showing only their fields when Claude follows the root-cause-capa skill from the Claude for Manufacturing plugin.